**Remote Services and Local Desktop Applications: Comparing Claude's Featured Connectors**

When Anthropic introduced its directory of tools that connect to Claude on July 14, 2025, it also featured new connectors built by its partners. Connectors link Claude to outside software, and the featured ones fell into two groups: those reaching remote services and those reaching local desktop applications. Both groups arrived alongside a directory meant for exploring and trying tools with a single click.

| | Remote services | Local desktop applications |
|---|---|---|
| Examples Anthropic named | Notion, Canva, Stripe | Figma, Socket, Prisma |
| Built by | Anthropic's partners | Anthropic's partners |
| Access at launch | Paid plan users only | Local desktop extensions through the Claude Desktop app |

Three of Anthropic's four example uses involved remote services. Under the label "Ship faster," Claude discussions are turned into organized Notion roadmaps. "Create designs" covers transforming creative briefs into Canva social media posts. "Manage payments" means accessing Stripe customer data and payment information.

The fourth example drew on a local desktop application. Anthropic labeled it "Improved design to code" and described it as turning Figma files into production-ready code. Socket and Prisma were named as local desktop applications with featured connectors, but none of the four example uses involved them.

The access row reflects the launch date. On July 14, 2025, the directory itself was available to all Claude users on web and desktop, and Anthropic attached the paid plan condition to connectors for remote apps and services.